**Seven days, seven buckets, but not one page**

Asking for seven items per page used to fit a week of daily data on Claude's legacy Usage and Cost API, where page size was measured in time buckets. In the beta Usage and Cost Analytics API a page is measured in rows, so a daily report grouped by model, with three models active each day, has 21 rows and overflows the default page of 20. More combinations with data mean more pages. The page size can be raised as far as 1,000 (minimum 1) through `limit`.